Rakuten uses scheduled deployments in Claude Managed Agents, which run an agent on a cron schedule, to analyze spreadsheet data and produce reports or decks weekly or monthly. Rakuten says its power users also put them on production logs and metrics, so a product manager can see the health of an application without creating an analytics dashboard.